**My Claude API request gets rejected when I put `defer_loading` on the computer use toolset entry. It works on my custom tools. What's different?**

The flag is in the wrong place. `defer_loading` keeps a tool out of context until Claude finds it with the tool search tool, and on an ordinary tool definition it sits at the top level beside `name` and `input_schema`.

The computer use toolset (`computer_toolset_20260801`) and the browser use toolset (`browser_toolset_20260801`) handle it differently. Each is one entry containing several member tools, and `defer_loading` is set for each member inside the entry's `configs` object. Setting it on the entry itself causes the API to reject the request.

Remove the entry-level flag and move it into `configs`, with the same resulting value for every enabled member.